Every morning a caterer searches for the same Claude chat about weekly menus, and she also wants one of her connected apps within a single click.

Pinning handles both in the new look, the beta layout for Claude on the web and Claude Desktop (rolling out gradually on Free, Pro, Max, and Ultra plans). Pins appear under Pinned at the top of the sidebar. For the chat, she hovers over it, clicks the three-dot menu "···," and selects "Pin." For a connector app, she hovers over Library, clicks "+," and selects "Pin to sidebar."

Two limits apply to apps. Some Free accounts don't have the "+" for pinning connector apps, and health and banking apps can't be pinned yet.